The scenario output table in the initiating-coverage skill reports results for Bull, Base and Bear. Its template shows seven metrics for 2029E, the last estimate year: revenue, EBITDA, EBITDA margin, net income, EPS (earnings per share), FCF (free cash flow) and FCF margin. One more row gives cumulative FCF for 2025-2029. Revenue, EBITDA, net income and FCF are stated in $M. The table is part of Step 8 of Task 2 in the skill, found in the equity-research plugin of Anthropic's anthropics/financial-services GitHub repository.